A construction project manager feeds Claude his paperwork a little at a time. The architect's specifications live in one Claude project, the subcontractor bids in another, and site reports get added only when he remembers. When he asks whether a bid matches the specifications, Claude has only half the picture.

Two practices for projects that use retrieval augmented generation (RAG) fix this. First, add all relevant documents and files upfront, since the more context Claude can access, the better it can help. Second, group related documents in the same project, which enables Claude to draw connections between different sources. He should put the specifications, bids and site reports for one building into a single project. Size is less of a concern on Pro, Max, Ultra, Team, and Enterprise plans, where RAG automatically expands capacity by up to 10x near the context window limit.